**Q: Can I pass an arbitrary string, like an error message, as a property to `$.telemetry.log` in Claude Code?**

No. Claude Code's `telemetry` mod lets nothing free-form reach a row. An event name, a feature name and a `reason` must be snake_case tokens. A property's value must be a finite number, a boolean, or a Choice, which is a string named together with the list it is chosen from. An entry may have at most 20 properties, and these rules hold under `$.telemetry.log` and `$.telemetry.mark` alike. An entry that breaks a rule is refused before anything is queued, so a free-text message never reaches the batch.